**Fetching URLs found in `web_search` and `web_fetch` results**

Results from the `web_search` tool and from the `web_fetch` tool can both supply URLs for an agent to fetch, and both are allowed when nothing has been set. The Anthropic Terraform provider shows that case as null in its `anthropic_beta_agents` data source. The read-only attribute recording which of the two contribute is nested under `items.tools.agent_toolset_20260401.configs.web_fetch`:

```
url_sources.server_tool_results
```